To get hold of a session object (`IZoomVideoSDKSession*`) in the Zoom Video SDK for Windows, an application has two routes on the `IZoomVideoSDK` interface: joining with `joinSession(ZoomVideoSDKSessionContext& params)`, or asking for the current session with `getSessionInfo()`. A true-or-false check for being in a session comes from `isInSession()`. Leaving or ending the session goes through `leaveSession(bool end)`, which answers with a `ZoomVideoSDKErrors` code and not a session pointer. These signatures appear in the Zoom plugin's Windows API reference in anthropics/knowledge-work-plugins. Below, `sdk` is an `IZoomVideoSDK*`.

```cpp
IZoomVideoSDKSession* session = sdk->getSessionInfo();
bool inSession = sdk->isInSession();
```